**Q: I figured Claude Code only looks at whichever function I point it to. For a slowdown that started recently, won't I have to find the cause myself first?**

Anthropic claims otherwise. Its claude.com article "Optimize code performance quickly," dated October 6, 2025, says Claude Code, the agentic terminal coding tool, autonomously analyzes your entire codebase. It also says Claude Code correlates recent changes with performance degradation, which applies to a slowdown that appeared lately. The optimization recommendations it provides are described as specific and as targeting root causes rather than symptoms. The article positions this project-wide analysis for performance challenges that span multiple files or require architectural changes.